A formulation scientist receives a batch of designed sequences that look rich in glutamate and lysine, and she wants a systematic way to describe their charge. The Binder Gauntlet back-tests (`binder-gauntlet/backtests.md` in anthropics/life-sciences) define a charge group of developability descriptors:

- isoelectric point (pI)
- net charge at pH 7.4
- fraction of charged residues (D, E, K, R)
- largest positive (K, R) and negative (D, E) surface regions
- extreme net charge over any 10-residue window
- longest charged run

A surface region is the largest sum of exposed same-class surface among residues whose Cβ lies within 10 Å of an exposed residue of that class, so it requires a structure. She can read her values against the panel of 24 reference proteins, where pI runs from 4.04 to 9.24. A value outside a range is a prompt to look, not a verdict.